`environment.archived` and `memory_store.archived` are the Claude Managed Agents webhooks for archiving an environment or a memory store. Repeating the archive operation on a resource that is already archived emits no further event. Deletion is treated differently: `environment.deleted` and `memory_store.deleted` fire even when the deleted environment or store had been archived beforehand. After either deletion event there is no object left to fetch, so the handler takes the event as final.